A coworking space operator has a rule that is easy to say aloud: if a member sounds as though they are preparing to leave, the message goes to the community manager. The developer tried a word list ("cancel", "quit", "terminate"), which missed "we've outgrown the desk and toured another building" and flagged "please cancel my room booking."

The word list fails because the rule depends on meaning. Traditional ML approaches often rely on simple pattern matching or on bag-of-words models, which look at the words present. When classification rules rest on semantic understanding, Claude is preferable: it excels at applying underlying rules when classes are defined by conditions rather than by examples.

So the developer states the condition itself in a classification prompt for the Claude API, describing the class as members who signal an intent to end their membership, and Claude applies that rule to each ticket.